Every Monday a ski-rental chain runs an agent that reprices its gear. The Ruby worker lumps "something went wrong" together with "the run is over" and exits on both, so the staff never see what the agent does after a hiccup.

Claude Managed Agents sends these as separate events that call for opposite handling. After `session.error`, work can stay open, so the loop prints the problem and continues to read. On `session.status_terminated`, the loop breaks with no further check. In the Anthropic Ruby SDK (the `client.beta.sessions.events` stream):

```ruby
stream.each do |event|
  case event.type
  in :"session.error"
    puts "\n[Error: #{event.error&.message || "unknown"}]"
  in :"session.status_terminated"
    break
  else
    # remaining event types
  end
end
```

The `&.` operator keeps the `puts` line from failing when `event.error` is nil, and `|| "unknown"` supplies text when no message is available.